Guru's MCP Server, as described in Guru's Claude marketplace listing, connects Anthropic's Claude to a company's "trusted knowledge layer." Guru says the result is that every AI answer is grounded in information that is verified and permission-aware. The listing sets this against two things it says answers should not rest on: outdated docs and hallucinations.